`2026-10-21` is the API version that `anthropic-ai/sdk`, the Anthropic PHP SDK, sends from release 1.0.0 onward. Amazon Bedrock accepts that version only for Claude 4.7 and later. A PHP project that calls an older Claude model on Bedrock therefore stays on the 0.x releases of the SDK:

```bash
composer require "anthropic-ai/sdk:^0.61"
```